# How to Replace Salesforce Beta Settings for Claude Desktop in the Enterprise Admin Console

These steps cover the admin work of moving Claude Desktop off Salesforce's beta MCP server. Users install and connect the new Salesforce plugin afterward.

**In Salesforce.** A Salesforce admin completes the full org preparation, even though the beta is already set up. A production org needs usage-based billing first, and a sandbox org doesn't.

1. In Salesforce's Headless Toolkit App, register Claude Desktop as an agent that runs on each user's local machine, not on a provider's server. Set **Redirect URL** to `http://localhost:53280/callback`.
2. Copy the agent's new **Consumer Key**. A local-machine agent doesn't need the consumer secret.
3. Activate the **Salesforce** MCP server.

**The marketplace entry.** At claude.ai, open **Organization settings**, then the **Plugins** page under **Desktop 3P**. The Salesforce entry under **Plugin marketplaces** should point to the GitHub repository `salesforce/salesforce-skills` with **Ref** set to `claude-prod-ga`.

**The server entry.** On the **Connectors** page under **Desktop 3P**, give the Salesforce entry under **Managed MCP servers** these values, then click **Save changes**.

| Field | Value |
| - | - |
| **Name** | `salesforce` |
| **Transport** | **Streamable HTTP** |
| **URL** | `https://api.salesforce.com/platform/mcp/v1/platform/headless` |
| **OAuth** | **Bring your own client** |
| **Client ID** | The new Consumer Key |
| **Authorization server** | `["https://login.salesforce.com"]` |
| **Callback host** | `localhost` |

A sandbox org uses `https://api.salesforce.com/platform/mcp/v1/sandbox/platform/headless` as the URL and its own login URL, such as `["https://test.salesforce.com"]`, as the authorization server.

**Group copies.** If a group's permission policy holds a copy of either entry, change that copy to the same values.